A customer who speaks in natural language over a voice channel and a human agent who needs a summary or relevant knowledge during an interaction are served by different parts of Humach's customer experience platform, mAI Pilot, which runs on Claude in Amazon Bedrock. For the human agent, the function that summarizes and supplies knowledge is Live Agent Assistance. For the customer on a voice channel, it is the Digital Voice Agent.